**Clearing legacy settings after Standard and Premium seats are retired**

Legacy settings can remain cached after Anthropic converts a Claude Enterprise organization's Standard and Premium seats to the single Claude Enterprise seat. Invites do not need to be re-sent and seats do not need to be removed and re-added, because seats convert in place. Each person still has one action to take in order to refresh the experience. When the seat type migration has finished, every employee, from the Primary Owner to Owners and Users, should log out and log back in.